"Where do I even get a bot?" asks Adaeze, a wedding photographer who has never made one but wants to chat with her coding assistant from her phone.

The Telegram plugin for Claude Code needs a bot created through @BotFather on Telegram. Adaeze opens a chat with @BotFather and sends `/newbot`. BotFather asks for two things. The name is the display name shown in chat headers, and it can be anything, spaces included. The username is a unique handle that ends in `bot`, such as `my_assistant_bot`, and it becomes the bot's link: `t.me/my_assistant_bot`.

BotFather then replies with a token that looks like `123456789:AAHfiqksKZ8...`. The leading number and the colon are part of the token, so Adaeze copies the whole string. The plugin's server is given that token in a later step.